The default Privacy Impact Assessment template in the pia-generation skill, part of the privacy-legal plugin in Anthropic's claude-for-legal repository, records each risk as a table row. A row holds likelihood and impact, each rated L/M/H, a specific mitigation, a status of Done, Planned or Gap, and an owner. An assessment of residual risk after mitigations follows the table. The next section is a data subject rights table covering access, deletion, correction, portability and objection.